**Timeline: How Cresta's Conductor went from internal tool to product**

Conductor is a natural language agent builder from Cresta, a customer experience (CX) company founded in 2017. Anthropic described its development in an article dated October 5, 2026.

**Stage 1: an internal tool.** Cresta built an early version with Claude Sonnet and Claude Opus to help internal teams support customer deployments. Cresta's own forward-deployed team used Conductor to learn three things: which development tasks could be made repeatable, where context counted most, and what builders needed to inspect as the work progressed.

**Throughout the build: a boundary on what to engineer.** Cresta separated the expertise that only it could supply, namely its conversation data and its understanding of customer experience, from what it could take off the shelf from the Claude Agent SDK. The SDK is the general-purpose harness beneath Conductor that gathers context, calls tools, and writes and runs code. The team refused to build anything that fell on the wrong side of that line.

**Stage 2: meeting a quality bar.** Conductor stayed internal until its output matched what an engineer with deep AI expertise would build. The Cresta team calls this practice dogfooding, meaning that a company uses its own product before offering it to others, and recommends it.

**Stage 3: release to customers and partners.** Success in the internal work gave the team the confidence to offer the same capabilities outside the company. Cresta reports that in early use cases across Cresta and its partners, Conductor cut initial deployment time roughly in half.